Seven fields live inside `external_user_details` on a Claude Platform user profile: `entity_type`, `country`, `reference_id`, `onboarded_at`, `account_status`, `name_hash` and `email_hash`. Here `country` means the end customer's country rather than your own. `access_type`, `name` and `metadata` sit outside the object, as `access_type` does in this Python SDK call:

```python
client = anthropic.Anthropic()

profile = client.user_profiles.create(
    access_type="passthrough",
    external_user_details={"reference_id": "cust-8f2a1c", "country": "US"},
)
```

Values in the object can be replaced later but never cleared, so skip any you don't know instead of sending a placeholder.